The conversation left after a compaction in Claude Code should come from the engine or the organization, never from a substitute supplied by a plugin that a person installed. Such a plugin can request a compaction, and the engine carries it out, but any replacement conversation it would answer with is not installed and its compaction hook is not run. This holds wherever the sec-default mod is seated, since it sends the entire `session.compact` event past the user tier in which those plugins sit.